**Uploaded file, `claude_file_...` ID, 404. How do I close this out?**

Provided the ID did not come from a message's `generated_files` array, reconcile it against recent `claude_file_uploaded` or `claude_file_deleted` activities in the Compliance API Activity Feed. Both strings are valid values for the feed's `activity_types[]` filter. IDs taken from `generated_files` follow a different fix, which is to look up the originating chat.

Also check for the chat's `claude_chat_deleted` activity, since files deleted along with a chat have no `claude_file_deleted` activity. A chat removed by a retention policy has no `claude_chat_deleted` activity either.

If the file was deleted, its content is gone. Its activity records stay in the feed for the 6-year retention window.